**I set the MCP Inspector CLI's OAuth redirect to my dev box's hostname and it got rejected. Is there a force option?**

There is none. In the MCP Inspector CLI and TUI, `--callback-url <url>` sets the redirect URI sent to the authorization server, and its host must be loopback: `localhost`, `127.0.0.1` or any other `127.x.x.x` address, or `[::1]`. The local callback listener receives the authorization code over plaintext `http`, so any other host is rejected and no flag overrides that.

The default is `http://127.0.0.1:6276/oauth/callback`. A loopback alternative looks like this:

```bash
mcp-inspector --tui --callback-url http://localhost:6276/oauth/callback
```

`MCP_OAUTH_CALLBACK_URL` is the fallback for the flag. It is read by the CLI, the TUI and `mcpdo`, the package's separate experimental connection client.